MCP authorization comes first for a connector developer who wants Claude to sign in an organization's users automatically. The MCP server needs it implemented, with Protected Resource Metadata discovery as part of it, and the server has to satisfy Claude's authentication requirements too. With those in place, the developer can add Enterprise Managed Auth (auto-connect), the feature available on Claude Team and Enterprise plans.